Consider a Claude app that never searches the web and whose eval runner measures other things per case. The full viewer in the `/claude-api build-eval` workflow still looks, by exact key name, for `latency_s`, `tool_calls`, `web_searches` and a `usage` object with `input_tokens`, `output_tokens`, `cache_read_input_tokens` and `cache_creation_input_tokens`. Untracked ones come out as zeros. To make the table reflect what was really measured, the eval lists its own per-case fields in `_state.json` under `perf_fields`.